**New admin here. The Inference hooks page says our endpoint status is "Tripped". How do I get inspection running again?**

"Tripped" refers to the circuit breaker, which Inference hooks in Claude Enterprise triggers after sustained failures from your AI security server, the endpoint that returns allow or deny verdicts. While it is tripped, that server isn't contacted.

The manual reset has two steps, in this order. First, fix whatever is wrong with the server. Second, turn **Enforce verdicts** back on from the Inference hooks settings page, which resets the breaker. Configuring Inference hooks requires the `organization:manage` permission, held only by the **Owner** and **Primary owner** roles, so someone with the **Admin** role will need an owner to do it.